Every Amazon S3 bucket at a drone-mapping firm gets the same treatment from a nightly automation: the company's standard lifecycle rules replace whatever is there, and a notification target is attached. A new bucket that receives Anthropic's investigation requests is next in line.

Exclude it. That is the Case bucket for Enterprise Frontier Safeguards (beta) on Claude Platform, and its setup file asks you not to edit the configuration after deployment, except to set `ReviewExpiryDays`, which lengthens retention of cases, notices and responses.

Lifecycle rules shouldn't be edited directly. A bucket that lacks a required rule, or that gains an expiry rule, fails **Test setup** or a later check. Anthropic also doesn't recommend changing the bucket's notification settings to get alerts. Scheduled `ListObjectsV2` listing, or AWS CloudTrail data events matched in Amazon EventBridge, provide alerts without changing the bucket.